**`...Error` or `...Exception`? I can never remember the suffix for the Claude API spend-limit class.**

It depends on the SDK language. The error code is `enforced_spend_limit_reached`, returned by the Messages API with a 429 when the monthly spend cap is hit. Three SDKs use `Error` and three use `Exception`:

| Language | Class |
|---|---|
| Python | `anthropic.EnforcedSpendLimitReachedError` |
| TypeScript | `Anthropic.EnforcedSpendLimitReachedError` |
| Ruby | `Anthropic::EnforcedSpendLimitReachedError` |
| Java | `com.anthropic.models.EnforcedSpendLimitReachedException` |
| PHP | `Anthropic\EnforcedSpendLimitReachedException` |
| C# | `Anthropic.Models.AnthropicEnforcedSpendLimitReachedException` |

C# differs in one more way: its class name begins with `Anthropic`. Whichever language you write, put the branch for this class ahead of the branch for status 429, which would otherwise catch the error first.